**Quantities in packs of six**

*Our wholesale shop sells by the half dozen. I added `multipleOf: 6` to an `int` property in my PHP class and figured the Claude API now can't produce anything else. Is that how structured outputs treats it?*

The API does not enforce it. In the Claude PHP SDK, the numeric arguments of the `#[Constrained]` attribute, namely `minimum`, `maximum` and `multipleOf`, are handled on the SDK side.

```php
#[Constrained(description: 'Units ordered', minimum: 6, maximum: 120, multipleOf: 6)]
public int $quantity;
```

Three things happen to those numbers. The SDK takes them out of the schema it sends, so the field goes over as an integer without them. It appends them to the field's description, where Claude can read them. It then validates the response against them in your application.